A response of `code=201` with the message "Access token is expired." from the Zoom REST API calls for two actions in an app that acts on behalf of individual consenting users: refresh the token, then retry the call. Apps of that kind are User OAuth apps, as opposed to Server-to-Server OAuth apps. This handling is advised in Step 4, "Token Expiry and Refresh", of the Token + Scope Playbook in the partner-built Zoom plugin for Claude.